**Self-check: four questions on Anthropic's example Python async tool loop**

Background: with async tools on the Claude Messages API, a slow call is answered with a `tool_result` of `status: "running"` and gets its outcome later. Claude calls the declared `wait` tool when it has nothing else to do or say, and the application may hold that call, leaving it unanswered for a time.

**1. The slow `run_tests` tool is running, and Claude calls a quick tool. Does that call wait behind the tests?**
No. The quick tool receives its final result right away. The `run_tests` call was itself answered right away, with a running result, when the loop started the tests. If the tests happen to be done when the loop answers the quick call, their late result goes in the same message.

**2. One response contains both a quick tool call and `wait`. Which does the loop hold?**
Neither. A hold on `wait` would postpone the other tool's first result, so both calls are answered without delay.

**3. An error is raised during a hold. Is a `tool_use` block left without a result in `messages`?**
No. A response is stored only when every call in it has a result. During a hold, the response with the wait call hasn't been stored, so that call needs no answer when the loop stops.

**4. The API is briefly overloaded while the tests run. Why does the loop usually survive?**
Its client retries a failed request up to 10 times instead of the SDK's default of 2. If the last retry also fails, or the SDK doesn't retry that error, the loop still ends.